An empty constructor call turns into one with two arguments when Python code moves between the Google Cloud offerings for Claude. The starting point, for Claude Models on Google Cloud (Anthropic managed), looks like this:

```python
from anthropic import AnthropicGoogleCloud

client = AnthropicGoogleCloud()
```

For Claude Models on Google Cloud (Google managed), you supply your own project ID and a region, here `"global"` for the global endpoint. The class that accepts them is `AnthropicVertex`:

```python
from anthropic import AnthropicVertex

project_id = "MY_PROJECT_ID"  # use your project ID
region = "global"

client = AnthropicVertex(project_id=project_id, region=region)
```